A parent finishes a summer camp enrollment form with Claude's help and sees every box completed except the signature line at the bottom. She asks why it was left blank. The `/pdf-viewer:fill-form` command, in the PDF Viewer plugin of Anthropic's knowledge-work-plugins repository, notes that signature fields are usually separate. It tells Claude to fill the text first and then hand off to `/pdf-viewer:sign`, the plugin's command for placing a signature or initials image on the page.

The command's W-9 example ends the same way, with Claude saying: "Here's the filled form [screenshot]. The signature line is still blank — want to add your signature with `/pdf-viewer:sign`?" The parent's next step is to run `/pdf-viewer:sign` to place her signature image.